Yuki, a bioinformatics researcher, told Claude Code to ask her before any shell command. Later a labmate's project settings turned on isolation with automatic approval, and some commands began running without a question. In other sessions the questions came back.

Her rule is a bare `Bash` ask rule, meaning one that names the tool with no command pattern. The project sets this:

```json
{
  "sandbox": {
    "enabled": true,
    "autoAllowBashIfSandboxed": true
  }
}
```

Under Claude Code's `sandbox.autoAllowBashIfSandboxed` setting, sandboxed commands can skip a bare `Bash` ask rule. That holds outside two permission modes, plan mode and auto mode, where the skip doesn't apply. Her permission mode therefore accounts for the difference between sessions.

If Yuki wants her rules to decide, the key should be `false`. Sandboxed commands then go through the regular permission flow. `false` has been the default since v2.1.324.